**Getting the same distance from every wheel notch in Claude Code**

Ten quick notches of the mouse wheel move the conversation farther than ten slow ones in Claude Code's fullscreen rendering (research preview). The cause is acceleration, which Claude Code applies independently of the base speed that `CLAUDE_CODE_SCROLL_SPEED` multiplies. To make each notch scroll at one steady rate however fast you spin, use Claude Code v2.1.174 or newer and disable `wheelScrollAccelerationEnabled` in `settings.json`:

```json
{
  "wheelScrollAccelerationEnabled": false
}
```